# Questions and answers: nested accessors in the Anthropic Rust SDK

**What is a nested accessor?**
The Anthropic Rust SDK (`anthropic-sdk-rust`) groups methods under accessors such as `client.messages()`, `client.skills()`, `client.user_profiles()` and `client.organization()`. Some accessors lead to a further one, as in `client.skills().versions()`. At either level, a method takes a params struct, and awaiting it returns that method's response type.

**Where are skill versions managed?**
They are on `client.skills().versions()`. For the path `/v1/skills/{skill_id}/versions`, `create(VersionCreateParams)` sends a `POST` and returns `SkillVersion`, and `list(VersionListParams)` sends a `GET` and returns `Page<SkillVersion>`. For `/v1/skills/{skill_id}/versions/{version}`, `retrieve(VersionRetrieveParams)` sends a `GET` and returns `SkillVersion`, and `delete(VersionDeleteParams)` sends a `DELETE` and returns `DeletedSkillVersion`.

**Which call produces a `UserProfileActionUrl`?**
That type comes from `client.user_profiles().action_urls().create(ActionUrlCreateParams)`, which sends `POST /v1/user_profiles/{user_profile_id}/action_urls`.

**Is there a batches accessor under messages?**
Yes, `client.messages().batches()`. Its `create`, `retrieve` and `cancel` methods take `BatchCreateParams`, `BatchRetrieveParams` and `BatchCancelParams` and each return a `MessageBatch`. Cancelling is a `POST` to `/v1/messages/batches/{message_batch_id}/cancel`. The `list` method returns `Page<MessageBatch>`, and `delete` returns `DeletedMessageBatch`.

**Does `client.organization()` do anything without a nested accessor?**
It has one method of its own. `retrieve(OrganizationRetrieveParams)` calls `GET /v1/organizations/me` and returns `OrganizationInfo`. The path ends in `me` and has no ID placeholder.